**Q: What's the full list of things Claude can do through `browser_toolset_20260801`?**

The toolset, used through the Anthropic Python SDK, declares these member tools, grouped here for reading:

- Navigation and tabs: `navigate`, `list_tabs`, `new_tab`, `switch_tab`, `close_tab`
- Reading: `read_page`, `get_page_text`, `read_console`, `read_network`, `find`
- Forms and files: `form_input`, `file_upload`
- Viewing and scrolling: `screenshot`, `zoom`, `scroll`, `scroll_to`
- Mouse: `left_click`, `right_click`, `middle_click`, `double_click`, `triple_click`, `hover`, `left_click_drag`, `left_mouse_down`, `left_mouse_up`, `mouse_move`
- Keyboard: `type`, `key`, `hold_key`
- Other: `wait`, `javascript_exec`

What is available in a run depends on your driver. A member that your driver class doesn't override is sent to the API as `enabled: false`. `file_upload`, `read_console`, `read_network` and `javascript_exec` also stay off unless the `configs` option turns them on.